Does the iOS app actually embed Zoom's Meeting SDK, or does it use only a REST `join_url`? That is the first thing to settle, and the answer should be a Meeting SDK embed path. Web, React Native and Electron count as wrapper platforms, and they call for additional runtime and bridge checks. This integration-surface check is step one of the Meeting SDK iOS 5-Minute Preflight Runbook in the partner-built Zoom plugin for Claude.